**Q: Before I compare against my own setup: the OpenShell problems reported by the openshell-policy quickstart were seen on version 0.1.2 with the docker driver, correct?**

Correct, unless an entry is marked otherwise. The ISSUES.md of the openshell-policy reference in anthropics/claude-quickstarts says its findings were seen on NVIDIA OpenShell 0.1.2, with the gateway, supervisor and sandbox images all at tag `:0.1.2`. The compute driver was docker, and the gateway ran in a container with mTLS (mutual TLS). The host was Docker Desktop 29.8 on Apple silicon, and the configuration was the one in the project's `stack/openshell/` directory. Those are the conditions to compare with yours.